The model `claude-opus-5` reached ClaudeForFoundationModels (anthropics/ClaudeForFoundationModels) on 2026-07-24, and the release responsible was version 0.1.4. Newer Opus models were added in separate, later releases of the project. Version 0.2.1 brought `claude-opus-5-5` on 2026-09-22, and version 0.2.4 brought Opus 5.6 on 2026-12-21.